# Questions and answers: taints and synchronized files in the compliance feed

These answers concern activities returned by `GET /v1/compliance/activities` in the Claude Compliance API.

**What does "taint" mean in an activity type?**
It is the API's word for a compliance marker on an organization. One example is the marker that records an organization's HIPAA configuration.

**Which activity shows a marker being applied?**
`org_taint_added`. Its `taint` field, an optional string that can be null, identifies the marker that was added.

**How can I tell whether it went on a workspace or the whole organization?**
Check `workspace_id` on `org_taint_added`. A value there is the tagged ID of the workspace that received the marker. When the marker was applied at organization scope, the field is unset.

**And when a marker is taken away?**
The feed records `org_taint_removed`, whose `taint` field gives the removed marker, the HIPAA marker being one example.

**Why are there two activity types about deleting synchronized files?**
They mark different moments. `org_sync_deleting_synchronized_files_started` says that the organization started deleting synchronized files. `org_sync_synchronized_files_deleted` says that the organization's synchronized files were deleted.

**Can one request return both halves of a pair?**
Yes, because `activity_types[]` is an array:

```
GET /v1/compliance/activities?activity_types[]=org_taint_added&activity_types[]=org_taint_removed
```

The same pattern works for the two synchronized file types. The `type` field on each returned activity tells them apart.